**What fits into sixty minutes**

An event planner blocking out the agenda for an hour-long AI workshop needed realistic timings for each segment. Ussama Baggili, a PwC partner, gave the timings from PwC's Claude Code training in Anthropic's customer Q&A. Within 15 to 20 minutes, he said, participants had initial draft RFP responses, their answers to client proposal requests, ready for their review. Within another 15 to 20 minutes they had draft functional and technical specs. By the time the hour finished, people were posting screenshots in the team chat of the mobile apps they had built with Claude Code. These are Baggili's reported results for PwC's session, and he described the responses and specs as drafts.